A school board member is asked by a parent who helped shape the AI teaching tools that staff are using, and whether learning research played any part. She wants an accurate answer about authorship.

The README of the anthropics/k12-teacher-skills repository, which holds the agent skills included with Claude for Teachers, credits two organizations. Where noted, materials in the repository were co-developed by Anthropic and Learning Commons. According to the README, the two collaborated to help Claude create classroom materials that are grounded in academic standards and that follow best practices from learning science research.

The qualifier "Where noted" matters for her reply. The co-development credit applies to the materials that are marked that way, so she should check for such a note before telling the parent that a particular item was jointly made.